`accumulator.message()` has one precondition in the Anthropic Java SDK: the Claude stream must have been consumed all the way to its end. With that condition met, the `MessageAccumulator` (the helper that builds a final message from stream events) returns a `com.anthropic.models.messages.Message`. Called any earlier, the method throws.

```java
try (StreamResponse<RawMessageStreamEvent> streamResponse = client.messages().createStreaming(params)) {
    streamResponse.stream().forEach(accumulator::accumulate); // read every event
}
Message message = accumulator.message();
```